A dental group is opening a new clinic, and its operations analyst, Fatima, wants a report of the group's lines, a way to correct one entry, and a way to load a new batch. The Phone Numbers tag of the Zoom Phone API has the operations, as inventoried in the Zoom plugin in Anthropic's knowledge-work-plugins repository.

```
GET   /phone/numbers                   listAccountPhoneNumbers
GET   /phone/numbers/{phoneNumberId}   getPhoneNumberDetails
PATCH /phone/numbers/{phoneNumberId}   updatePhoneNumberDetails
POST  /phone/byoc_numbers              addBYOCNumber
```

The first call lists phone numbers for her report. A single number, identified by `phoneNumberId`, is read with GET and updated with PATCH. If the new batch consists of BYOC phone numbers, it goes to a path of its own, `POST /phone/byoc_numbers`, and not to `/phone/numbers`. Every path follows the base URL `https://api.zoom.us/v2`.